A user researcher preparing a readout wants customer voices on her slides, taken word for word from interviews and support chats. While Claude works through her request, she sees tool names go by and wants to know which of them deal with transcripts and quotations.

In the Rippit plugin for Claude, four tools cover conversations and quotes:

```
read_conversations
show_conversations_preview
find_quotes
get_quotes_status
```

Two of the names refer to conversations and two to quotes. They belong to a plugin in which every finding links back to the rows behind it and Claude can read full conversations to pull the verbatim quotes behind a finding. When the researcher sees `find_quotes` or `read_conversations` appear, she is looking at Rippit's conversation and quote tools.